The lead of a three-person security team cannot have someone look at every warning first, and he wants a sensible way to divide the work between people and software. Jack Naglieri, founder of the cloud security monitoring company Panther, described his preferred division in Anthropic's Panther case study. "Security teams are best served to create signals relevant to them, while Claude can be our first line of defense in judging the overall risk level," he said. People define the signals that matter to their organization, and Claude makes the first judgment of risk. Naglieri called this pattern "very scalable and high fidelity versus always putting a human on the receiving end." Panther runs Claude in Amazon Bedrock, and Naglieri named Claude 3.5 Sonnet for its more sophisticated analysis.